# Three places Claude Tag gets its working knowledge

Claude Tag, where Claude works in an organization's Slack channels, draws on instructions kept in several places. Three of them differ in what they hold and when they apply.

**Repository context files.** A repository that an admin has granted to Claude Tag can carry a `CLAUDE.md` file and rule files matching `.claude/rules/*.md`. They load when Claude clones that repository, and they use the format that Claude Code uses. One file is left out: the repository's `.mcp.json` is not loaded, so an MCP server has to arrive as a connector or in an attached plugin.

**The skills repository.** A skill is a set of instructions for a tool or a process, and an organization can keep its skills in a git repository, grouped into plugins. A skill stored there reaches every channel under the scope it is attached to. That breadth suits reusable material: the correct way to call a specific API, a runbook any team would pick up, and tool-specific gotchas like rate limits, pagination and auth headers.

**Channel memory.** Some facts matter only locally. Who owns what in a team, a decision a channel made once, and the output format a channel prefers all belong in channel memory rather than in the skills repository.

Consider a platform team's channel in which Claude learns two things on the same day. The first is that a monitoring API needs a particular auth header. The second is that this team wants results in a table. The header goes into a skill, where every channel under the scope gets it, and the table preference stays in that channel's memory.